**I promised the faster Claude API setup would cost "no more than today." The best candidate on our eval measures slightly above our current cost per task. Is it disqualified?**

Only if the excess is bigger than the noise. A measured latency search, which compares many speed changes on an eval, counts a cost per task within the noise of the cost limit as being within that limit. "No more than today's cost" is read the same way, so a figure that differs from today's by less than the noise still qualifies.

Check what you're measuring, too. The cost limit per task applies to whole configurations, so compare the entire configuration's cost per task with the limit and don't judge each change inside it separately.